**Q: If I set Content capture to `userPrompts`, my collector gets only what people type, correct?**

No, `userPrompts` sends Claude's responses as well. In Claude Desktop on 3P (third-party deployments), `otlpContentCapture` ("Content capture", since 1.15962.0) is a list of content categories sent unredacted to your OpenTelemetry collector. It can contain any of five values:

- `userPrompts` covers what users type, and Claude's responses.
- `assistantResponses` covers Claude's responses.
- `toolDetails` covers tool inputs, such as a web search query.
- `toolContent` covers tool outputs, such as page text.
- `rawApiBodies` covers request and response bodies.

One kind of content ignores this list. What users type when rating a response is always sent.